**File store: backup and encryption duties**

A file store keeps the contents of every file handled by the Files API (preview) on self-hosted Claude Managed Agents. It's a bucket, or a directory for servers on one host. Two gaps fall to the operator. Database backups don't cover what's in the store, so it needs a backup of its own. The server also doesn't encrypt those contents, so encrypting the store is your job as well.